After a tense meeting, Amara, a housing clinic student, has promised her client a letter by Friday, is waiting on a copy of the lease, and noticed the client's adult son answering for her. She needs to know where each detail goes.

The client communication log template in the legal-clinic plugin (Claude for Law School Clinics) has a field for each:

```markdown
**Summary:**
[What happened, 2-4 sentences. Substance plus tone where it matters.]

**Action items:**
- [Item the student owes the client, with deadline]
- [Item the client owes the student, with expected timing]

**Follow-up due:** [date if applicable]

**Notes:**
[Anything that matters but doesn't fit above — language used, family dynamic observed, client anxiety level]
```

Amara summarizes the meeting in two to four sentences, including tone. The letter and the lease become action items with their timing. She adds a follow-up date if one applies, and the son's role goes in notes.